**Q: The anthropic-sdk-typescript repo is on pnpm, right? Also, what do I run before pushing, and what does the breaking-change check in CI do?**

Right, the package manager is pnpm. The repository's contributor guide, CLAUDE.md, says to run the format script before you push:

```sh
./scripts/format
```

For a quick check, the tools to call directly are `prettier`, `eslint`, `tsc`, `vitest`, and `pnpm`. The CI job is named `detect-breaking-changes`. It checks out the generated tests from the base and runs `./scripts/lint` to see whether those tests still type-check against your branch.